The comps-analysis skill is part of the market-researcher agent plugin in Anthropic's GitHub repository anthropics/financial-services. It teaches Claude to build institutional-grade comparable company analyses, known as comps, which measure companies against their peers. Each analysis brings together three elements: operating metrics, valuation multiples and statistical benchmarking. The deliverable is a structured Excel workbook or spreadsheet laid out for peer comparison.